Before her team adopts an AI tool for investigating ledger mismatches, a head of accounting asks whether it could change the books while it investigates. For the break-trace skill, part of the GL Reconciler plugin in Anthropic's anthropics/financial-services repository, the instructions rule that out: "Only the resolver writes adjustments — this skill diagnoses, it does not post."

Under break-trace, Claude fetches the general ledger entry and the subledger transaction, compares them, and returns a root cause with an owner, an expected clear date and an action. Even when that action is `adjust`, writing the adjustment belongs to the resolver. The repository's README sets a wider limit: its agents do not post to a ledger, every output is staged for human sign-off, and the user is responsible for verifying outputs.